**Q: When projecting operating costs in a DCF, which line should the percentage be applied to?**

Revenue. The dcf-model skill in Anthropic's financial-services repository treats operating expenses based on gross profit as an error in a discounted cash flow (DCF) model, and illustrates it with the S&M operating expense line:

```
S&M: =E33*0.15    // E33 = Gross Profit (WRONG)
S&M: =E29*0.15    // E29 = Revenue (CORRECT)
```

Both formulas use the same 0.15 rate, and only the base differs. The skill's rationale is that operating expenses scale with revenue, not gross profit. Tying them to gross profit produces unrealistic margin progression and, in the skill's words, is "Not how businesses actually operate".